"All agent-written code stays in throwaway containers," reads the design note for a brewery's supply-ordering agent. On that assumption, the developer intends to place the agent backend on a host with broad access to internal systems.

The note is inaccurate for self-hosted Claude Managed Agents. It holds for shell and file tools, which the server (`cma-server`) never runs and which workers execute in your sandboxes. Dynamic workflows are different: with them, agents write scripts that run in your server's own process, outside any sandbox.

Workflows are on by default, so this applies to a fresh deployment without anyone enabling it. Before going live, the developer should review how workflows run on the server and correct the design note. Securing the server is the brewery's responsibility in this hosting option, which makes the choice of host worth revisiting as well.